**New to MCP here. When my client calls a tool over HTTP, what steps must it follow to build the headers?**

For a `tools/call` request over MCP's Streamable HTTP transport (protocol version 2026-07-28), the client MUST:

1. Take the standard header values from the request body, such as `method`, `params.name` and `params.uri`.
2. Add `Mcp-Method` and, where applicable, `Mcp-Name`.
3. Find `inputSchema` properties marked `x-mcp-header` (the annotation asking for a parameter to be mirrored) and read the value at each one's exact property path. With no value there, skip that header.
4. Encode each value, using `=?base64?{Base64EncodedValue}?=` when plain ASCII isn't safe.
5. Append `Mcp-Param-{Name}: {Value}`.

Calling `execute_sql`, whose `region` property has `"x-mcp-header": "Region"`, with `us-west1` yields these among the request's headers:

```text
Mcp-Method: tools/call
Mcp-Name: execute_sql
Mcp-Param-Region: us-west1
```